Three compliance reads on Claude Platform on AWS show up in CloudTrail as Management events, and each has a separate AWS IAM action in the `aws-external-anthropic` namespace. Fetching activities with `GET /v1/compliance/activities` requires `ListComplianceActivities`. Fetching review notices with `GET /v1/compliance/review/notices` requires `RevealAccountComplianceReviewNotices`. Opening one review item by ID with `GET /v1/compliance/review/items/{id}` requires `RevealAccountComplianceReviewItem`.